**`transcripts` field of a review case (Claude API, beta)**

`transcripts` is an array in the response of the Claude API's beta Get Review Case endpoint, `GET /v1/compliance/review/cases/{case_id}`. Its entries hold an `item_id` and a `user_profile_id`, as in this excerpt with placeholder values:

```json
{
  "transcripts": [
    {
      "item_id": "item_id",
      "user_profile_id": "user_profile_id"
    }
  ]
}
```

The surrounding object is a compliance review case, a record of messages that Anthropic flagged and sent to an organization to review. A case lists messages by ID and doesn't include their content.